In a screenwriting app, writers ask an assistant to rename a character or trim a scene, and it alters the script files directly. An "oops" button tells the model to take back its last change. The integration dates from Claude Haiku 3.5, and the developer is bringing it to Claude Haiku 5.5.

File changes like these go through the text editor tool. For code moving from Claude Haiku 3.5 or Claude Haiku 3 to Claude Haiku 5.5, the version to use is `text_editor_20250728`, and its tool name is `str_replace_based_edit_tool`. The developer updates the version and the name in the request, and updates any handler that dispatches on the tool name.

The "oops" button needs rework, because `text_editor_20250728` has no `undo_edit` command. The app can save its own copy of a file before each edit and restore it when the button is pressed.